Organizations that use zero data retention have one step to add when picking a model on Claude Platform: reading the data retention requirements ahead of the decision. Anthropic names two current models for which this step applies. One is the recommended starting model, Claude Opus 5.6, and the other is the most capable model, Claude Fable 5.2.